An empty result from an investor-side funding query may be caused by the wrong role value. Investor-perspective lookups require `company_investing_in_round_of_funding`, whereas `company_raising_funds` suits lookups about companies that raised money, and mixing them up in either direction is worth ruling out. Checking the `role` parameter this way is part of the entity resolution troubleshooting in funding-digest, the deal flow digest skill in the partner-built S&P Global plugin in the anthropics/financial-services repository.